**Every Monday someone on our team has to remember to launch our Claude reporting agent, and sometimes nobody does. Does the platform have a way to take the human out of that step?**

A scheduled deployment in Claude Managed Agents (beta) does this. It lets an agent start its own sessions on a cron schedule, so the Monday report runs on a predictable cadence and nobody has to open a session by hand. You create and manage it with the Deployments API, which is part of the Claude API.

There is one quota to keep in mind if the idea spreads to other teams: an organization can have at most 1,000 scheduled deployments. Contact Anthropic support if you need more than that.